The platform engineer at a bike-sharing company has two IAM roles on her screen: one that the backend uses to send requests, and one that the maintenance-triage agent will run under. She is tempted to duplicate the first role's policy onto the second and move on.

A duplicate would be wrong for Claude Managed Agents on Amazon Bedrock (beta). The session's role, which an agent names in `execution_identity` unless the session names another, needs different permissions from the role whose credentials sign the requests. Claude Managed Agents also has its own `bedrock:` IAM actions.

She writes a separate policy for each role. AWS's guide to Claude Managed Agents lists the permissions for the signing role and for the session's role, and she builds both policies from those lists.